**Q: My understanding is that the cease-and-desist triage memo from the ip-legal plugin says up front that it isn't a legal opinion. Correct?**

That is correct. The triage memo template in the cease-desist skill of Anthropic's claude-for-legal ip-legal plugin places a banner directly under the title, headed "READ FOR TRIAGE, NOT OPINION." The banner says the memo is "an intake scan and options analysis — not a legal merit opinion," and describes the assessment as a structured read to support counsel's decision on routing and response. It also states that every cited statute, rule or case is flagged for SME (subject-matter expert) verification, and that "every merit call is the counsel's, not this skill's."